**Does Optilogic in Claude look at demand only as a company-wide total? And is routing out of scope?**

Both assumptions are mistaken, according to Optilogic's Claude Marketplace listing. On demand, Optilogic says it can analyze at the SKU and location level. An SKU, or stock keeping unit, is an individual product item. It can then trace how that demand is served across the network. On routing, Optilogic says it can answer both strategic and tactical questions, with the aim of driving cost savings and service level improvements. A planner could therefore ask about one product at one location, follow how the network serves that demand, and raise routing questions as well.